At a subtitling company, the glossary team works in a workspace of its own, apart from the organization's default. Its engineer has scoped a federation rule to it and wants the new tunnel for the glossary server to appear there too.

The setup component for MCP tunnels on Claude Platform (research preview), which provisions the tunnel in the Docker Compose install with programmatic access, uses the default workspace unless told otherwise. A Workload Identity Federation rule scoped to any other workspace therefore calls for one more export:

```bash
export ANTHROPIC_FEDERATION_RULE_ID=fdrl_...
export ANTHROPIC_ORGANIZATION_ID=00000000-0000-0000-0000-000000000000
export ANTHROPIC_WORKSPACE_ID=wrkspc_...
```

She also sets `ANTHROPIC_IDENTITY_TOKEN` and leaves `TUNNEL_ID` unset, so that `docker compose run --rm setup` creates the tunnel automatically. That tunnel is created in the workspace setup is using, here the glossary team's.